On his first morning at a new job, Daniel opens Claude Code and is told that Claude Max, Ultra, or Pro is required to connect. He is puzzled, because his company has a Team plan and he should have access through it. He starts wondering whether he must buy a personal subscription.

For a member of a Team or Enterprise plan, this error means that the wrong login method was selected on the Claude Code setup screen. The fix is to sign in again from within Claude Code:

```
/login
```

This time Daniel selects the account associated with his primary work email address. If he still can't connect after that, the Claude Help Center article "Having trouble using your Team or Enterprise account to access Claude Code?" is the next place to look.